The response body seen by an Anthropic PHP SDK middleware still has to be decoded by the SDK afterwards. A middleware that reads it must therefore either rewind it or return `$response->withBody(...)` holding a new body. Streaming bodies are the exception: they cannot be rewound, so a middleware has to let them through without reading them.

```php
$middleware = function (RequestInterface $request, \Closure $next): ResponseInterface {
    $response = $next($request);

    return $response; // streaming body left unread
};
```